**Q: Did anyone at NRI say what stood out about Claude compared with the other models they tried?**

Yuki Kitamura, promotion leader in Nomura Research Institute's AI Center of Excellence (AI-CoE), pointed to instruction following. In Anthropic's case study, Kitamura said: "What surprised us was how Claude could understand and follow complex instructions where other AI models had more trouble." That mattered for Japanese business documents, which have distinctive formats and specialized terminology. Anthropic's case study also credits Claude's comprehension of Japanese language nuances for making it the optimal choice for NRI's document review system, where understanding context and business requirements accurately is essential. The model version the case study names is Claude 3.5 Sonnet, which had top performance in NRI's internal benchmarks.